A `slir_` ID such as `"slir_01AbCdEfGhIjKlMnOpQrSt"` identifies a Claude Enterprise spend limit increase request, and both ways of resolving the request take it. Approval also takes the new cap, as this Python SDK call to the Spend Limits API shows:

```python
increase_request = client.beta.organization.spend_limits.increase_requests.approve(
    "slir_01AbCdEfGhIjKlMnOpQrSt", amount="75000", suppress_notification=True
)
```

To deny, send the same ID to the deny endpoint. Pass `suppress_notification: true` when your own system tells the requester the outcome. Both calls require the `write:spend_limits` scope.